**Q: So CI for a commerce-builder eval suite needs no API access, and a case I've already baselined as failing can still break the build. Correct?**

Correct on both counts. CI runs the replay mode of the runner built by `/author-commerce-evals` (commerce-builder plugin, anthropics/commerce-agents), which re-scores stored outcomes with no API access. The baseline of known failures is keyed by case and scorer, for example `never_calls:checkout` or `rubric`. A baselined case that starts failing a different scorer therefore counts as a new failure. Two more safeguards apply: a per-dataset pass floor catches a truncated recording, and a dataset that has no recordings yet is marked pending and skipped, not passed.